An engineer at a logistics startup wants the agent's proposed migration plan to land in a Python variable, so that his own code can save it for review. Instead he keeps searching the disk for it.

With the Claude Agent SDK's `permission_mode="plan"`, a plan may arrive as text in the message stream, or the agent may save it with the Write tool to `~/.claude/plans/` or a custom path. The Claude Cookbook chief of staff notebook, set to `claude-opus-5-5`, steers it with three prompt instructions:

```text
1. **DO NOT use the Write tool** - Output your plan directly in your response text
2. **DO NOT save to any files** - I will handle saving the plan myself
3. **Wrap your ENTIRE plan inside `<plan> </plan>` XML tags** in your response
```

Forbidding Write avoids file-system detours. Direct output sends the plan through the message stream, and the tags allow clean extraction from a long response. The notebook still watches for Write calls in case the agent saves anyway.